At a newsroom that uses Claude to draft headlines, a tools developer has the ID of one exchange that Anthropic flagged for review. He wants to dump the whole record to his terminal before building anything larger, and he was about to hand-write an HTTP call.

The Python SDK already has a method for this. It belongs to the Safety Cases API, which is in beta and is part of the Compliance API. A Safety Case lists its flagged messages in `transcripts`, and each entry's `item_id` is the argument to pass:

```python
client = anthropic.Anthropic()

item = client.beta.compliance.review.items.retrieve("msg_01XFDUDYJgAACzvnptvVoYEL")

print(item.to_json())
```

The last line prints the result, which holds the message and the recorded sender. On Claude Platform, the client is built without a key because the SDK picks up the `flagged_messages:read` access token from the CLI sign-in or federation settings.